**Q: One supply-house invoice, materials for three jobs. How does ap-processor divide it?**

The coding rules of the ap-processor skill, in Anthropic's small-business plugin, give two ways. When the invoice lines carry job references, Claude is told to split by line; many suppliers print the job name or purchase order (PO) on each line. When the owner gives an allocation, Claude is told to split by it and record it, so the same vendor gets the same treatment next time. The rules describe a single invoice covering several jobs as normal in the trades and call it the most common source of bad margin data. They also rule out spreading the amount evenly as a default.